"Models built for legal reasoning" is the heading under which Anthropic's Claude for legal teams page (claude.com/solutions/legal) describes how Claude is evaluated for legal work. Anthropic states there that Claude is tested in three areas: contract review, citation accuracy, and long-document comprehension. It adds that Claude's models meet high legal benchmarks. The statement is Anthropic's own and refers to the models in general, without naming a version.